When a work project's scope keeps growing, the person leading it needs to see which parts deserve priority. Data from the tools the team already uses can show this and help cut the scope down. Pulling that data in is something the person can do with Claude, the AI assistant made by Anthropic that people chat with.